Someone who wants to see Claude's Cowork mode taken from initial setup through to a finished deliverable can watch a one-hour, hands-on session that Anthropic's Cowork team offers on demand. Besides that walk from setup to result, the hour covers two more topics: teaching Claude how a team works, and the tools through which Cowork gathers context from existing tools, the browser and documents. Anthropic titles this introductory webinar "Cowork Workshop: Foundations".